An open-source maintainer pastes the same four-paragraph review checklist into his coding assistant every time a contribution arrives. He keeps the text in a notes app and would like to call it up with a short command instead.

Custom slash commands, introduced in Claude Code 0.2.31, fit this job. Claude Code is Anthropic's agentic coding tool that lives in the terminal, and a slash command is one typed with a leading `/`. From that release, Markdown files in `.claude/commands/` directories appeared as custom slash commands that insert prompts into the conversation.

The maintainer would save his checklist as a Markdown file in this directory:

```
.claude/commands/
```

The file then showed up as a custom slash command, and choosing it inserted the checklist prompt into his conversation.